Host preparation, sync configuration, read-only stores, and conflicts are four topics that arise for one kind of session resource in Claude Managed Agents self-hosted sandboxes, a beta feature for running agent tools on your own infrastructure. That resource is the memory store. Its type, `memory_store`, is the only one that self-hosted sandboxes support, and a session there that includes a `file` or `github_repository` resource is rejected with a 400 error.